Call sheets for an independent film crew live in Notion, and a Claude Managed Agents assistant updates them through Notion's MCP server. The developer has both OAuth tokens and a client ID, but her draft JSON puts the renewal details at the top level, beside `display_name`.

They belong one level down. In a vault credential, Anthropic's stored record of a secret, the `refresh` block goes inside `auth`, alongside `type`, `mcp_server_url`, `access_token` and `expires_at`:

```json
{
  "display_name": "Notion (film crew)",
  "auth": {
    "type": "mcp_oauth",
    "mcp_server_url": "https://mcp.notion.com/mcp",
    "access_token": "<current access token>",
    "expires_at": "2026-04-02T14:00:00Z",
    "refresh": {
      "refresh_token": "<refresh token>",
      "client_id": "<your OAuth client_id>",
      "token_endpoint": "https://api.notion.com/v1/oauth/token",
      "token_endpoint_auth": { "type": "none" }
    }
  }
}
```

This block turns on auto-refresh. Anthropic posts the `refresh_token` grant to `token_endpoint`, and `"none"` marks a public OAuth client with no secret.